**Q: Which web search and web fetch tool versions can I use with Claude on an Azure-hosted Microsoft Foundry deployment?**

Only the basic ones: `web_search_20250305` for web search and `web_fetch_20250910` for web fetch. A request that names a later version of either tool comes back as `400 Bad Request`, and that response is intentional.

Being limited to those versions means three capabilities are absent on deployments hosted on Azure: dynamic filtering, response inclusion and cache bypass. If your application depends on a later version, use Foundry's other hosting option, hosted on Anthropic, where the service runs on Anthropic infrastructure and later tool versions are available. You choose the hosting option when you configure a deployment.